**Shortest prompt that gets Claude Fable 5.2 to clean up duplication while it codes?**

One sentence that assigns ownership:

```text
You are the owner and long-term maintainer of this codebase, and its design is up to you.
```

Add it when you want Claude Fable 5.2 to improve the structure as it works. The model becomes far more likely to fold duplicated code into a single shared function. On Anthropic's small coding tasks, consolidation happened in about 75 percent of runs that included the sentence, compared with under 10 percent of runs that lacked it. Expect more output tokens and some changes you didn't request.